**Q: I'm new to this. I ran `ant apply .` in the claude-quickstarts webhook demo, and now I'm asked for an environment ID and a key. Where do I find those?**

The IDs are in `claude-lock.json`, the lockfile that `ant apply .` writes in `managed-agents/self-hosted-sandboxes/webhook-demo/`. Each resource is listed under the path of the file that declares it, so you look it up with `jq`:

```sh
jq -r '.resources["./environments/webhook-demo.yaml"].id' claude-lock.json
jq -r '.resources["./agents/webhook-demo.md"].id' claude-lock.json
```

The first command prints the `env_...` ID of the environment, and the second prints the agent's ID. The environment key is a separate step. You mint it in the Console: open Environments, select that environment, and go to Keys.